**Caught Claude Opus 5 spinning up a helper just to review its own patch. Got wording that stops this without banning subagents entirely?**

This prompt rules out self-review by subagent and still permits delegation for large parallel work:

```text
Delegate to a subagent only for large tasks that are genuinely independent and parallelizable, such as a wide multi-file investigation. Do not delegate work you can finish yourself in a handful of tool calls, and do not use subagents to verify or double-check your own work. If one subagent can complete the task, use one rather than several, and keep spawn counts low.
```

Claude Opus 5 delegates more readily than prior models, so explicit rules help. Also search your existing prompt for a line such as "use a subagent to verify" and delete it, because it causes over-verification on Claude Opus 5.